Teams that want to catch code vulnerabilities, decide which matter most and fix them before release have an option on Claude Marketplace that combines two methods. One method is analysis based on rules, and the other is AI reasoning. Anthropic introduced this listing on November 4, 2026, in its group of products for securing code and systems, under the name Checkmarx One.